From `claude-haiku-4-5-20251001` to `claude-fable-5-2`, every model shares one availability status for charging Messages API usage to a customer's own Claude organization: beta. That capability on the Claude API is called Linked billing, and picking a different model doesn't take it out of beta. Plan for prerelease conditions, since it's part of Claude Platform OAuth, which might not be suitable for production use and whose endpoints, parameters and behavior can change.